**A game master that mostly narrates**

In a tabletop role-playing app built on the Claude API, most player messages are simple moves, and a few need careful rulings on overlapping rules. The developer tried changing the request's top-level thinking setting mid-campaign and saw cache reads disappear.

Changing top-level effort mid-session invalidates the prompt cache. Per-message effort is the form to use: it changes effort between user turns while keeping the cached prefix. It works only where it is accepted, so the developer should check that, along with when a change takes effect and how long it holds.

It fits when an effort sweep gives a mixed curve, meaning that some tasks flip between pass and fail across levels while the rest do not. Routine turns then run at the lower setting and only the demanding rulings get more effort. The change is a tradeoff and needs validating on the eval.